An operations engineer, Dmitri, has collected shell scripts for his Claude Code plugin's hooks. One looks for leaked keys, another checks tests, a third messages the team. They all share a folder, and newcomers can't tell them apart.

The advanced example of the plugin-structure skill, in the plugin-dev plugin of Anthropic's anthropics/claude-plugins-official repository, separates configuration from scripts. Its sample plugin enterprise-devops keeps the hook configuration in `hooks/hooks.json` and sorts the shell scripts by purpose under `hooks/scripts/`.

There are three subfolders. `security/` contains scan-secrets.sh, validate-permissions.sh and audit-changes.sh. `quality/` contains check-config.sh and verify-tests.sh. `workflow/` contains notify-team.sh and update-status.sh. Following this pattern, Dmitri's key scanner goes in `hooks/scripts/security/`, his test check in `hooks/scripts/quality/` and his team message in `hooks/scripts/workflow/`.